# Comparing the inputs of three TRES Finance mutations

Three GraphQL mutations used by the tres-cost-basis skill (TRES Finance plugin for Claude Code) differ in what they target, how they type their inputs and what they return. `bulkFiatEdit` overrides fiat unit prices over a date range. `updateReevaluation` changes a reevaluation, an adjustment to the fair market value of inventory lots. `setSpecIdRules` assigns specific acquisition lots to a disposal.

| | `bulkFiatEdit` | `updateReevaluation` | `setSpecIdRules` |
|---|---|---|---|
| Identifiers | `assetClassId` (Int) | `reevaluationId`, `assetClassId` | `subTransactionId` |
| Price | `unitPrice` (Float) | `unitPrice` (Decimal) | none |
| Time | `startDate`, `endDate` | `timestamp` (DateTime) | none |
| Other inputs | `currency`, optional `updateExistingFiat` (Boolean) | `currency` | `specIdRules` |
| Returns | `success`, `message` | `status` | `success` |

The two price-bearing mutations type `unitPrice` differently: a Float for the bulk edit and a Decimal for the reevaluation update. They also treat time differently, with a pair of dates in one case and a single DateTime in the other. For `bulkFiatEdit`, the `assetClassId` is found by querying `assetClass` by symbol first. All five arguments of `updateReevaluation` are required.

`setSpecIdRules` points at sub-transactions, in two roles. The top-level `subTransactionId` is the outflow, meaning the disposal. Every rule in the list then has this shape:

```json
{
  "disposedLotSubTransactionId": "67890",
  "amount": 1.5,
  "priority": 1
}
```

`disposedLotSubTransactionId` is the inflow, or acquisition, used as the cost lot. `amount` is the portion of that lot to dispose, and `priority` sets the processing order, where 1 goes first.